**Q: How many patients are being screened in the Qualified Health and University of Texas work with Claude? I've seen two different numbers.**

Anthropic's case study gives both numbers, and it attaches them to different organizations. At The University of Texas Medical Branch (UTMB), a patient population of more than 1 million is being screened by protocols built on Claude to identify candidates for intervention. The case study separately reports that Qualified Health and the University of Texas System screen a 2 million patient population to identify candidates for life-saving interventions. The 1 million+ figure is stated for UTMB specifically, while the 2 million figure is stated for Qualified Health and the UT System.